**Q: Can you show me what the privacy-legal PIA skill considers a badly written risk, and how it would fix one?**

The pia-generation skill in Anthropic's claude-for-legal repository gives three bad examples for a Privacy Impact Assessment (PIA).

"Data breach" applies to everything and says nothing. A better version describes location history accessible by support staff via the admin panel without audit logging, so a malicious insider could track a user undetected.

"Non-compliance with GDPR" is circular, because the PIA is supposed to assess compliance. The fix is to name the specific article and the gap.

"Users might not like it" is vague. The skill's improvement reads: "Users who opted out of marketing may still receive this because the opt-out flag isn't checked in this flow."